**Recognizing an admin block on remote MCP servers in code**

An application that sends remote Model Context Protocol (MCP) servers to the Messages API through `mcp_servers` may want to tell an organization-level block apart from other failures. The block occurs when an organization admin has turned off **Allow access to the MCP connector**, the setting for Claude's beta MCP connector. In that case the application can move to an MCP client that it runs itself, paired with the client-side MCP helpers in the Anthropic SDK, since the setting doesn't affect such clients. The error code to look for is `organization_mcp_servers_disabled`.